A staff engineer at an online furniture store has been asked to prototype a shopping assistant. Before writing one from nothing, he wants to know whether someone has already collected working patterns that he can copy and adapt.

Anthropic publishes an open blueprint for commerce agents on Claude, which it describes as its best practices from commerce teams in one forkable repository. The repository holds three things. There are two agents: a consumer agent for shoppers and a merchant agent for store operations. There are four vertical implementations, meaning versions for particular industries: retail, travel, telecom, and entertainment. Finally, a Claude Code plugin is included to wire the blueprint to a company's own catalog. The engineer would fork the repository, start from the consumer agent and the retail implementation, and use the plugin to connect his furniture catalog.